**A pre-launch check for Claude applications**

Before an application built on the Claude API ships, three sources of variation deserve attention: models start from different default levels of token spending, the best first level to try changes with the model and the workload, and each level's impact depends on the type of task. Two actions address them. Write the level into the request so that no default chooses it, and test performance on the application's specific use cases. The parameter concerned is effort, sent in the Messages API as `output_config.effort`.